The drafts endpoint of the Zoom Mail REST API, `https://api.zoom.us/v2/emails/mailboxes/{mailbox}/drafts`, creates a draft from a POST request. It takes the same body as the send endpoint: a JSON object whose `raw` field holds a base64-encoded RFC 2822 message. In the Zoom plugin for Claude's example below, `generateEmailMessage` is the helper that builds the RFC 2822 string and base64-encodes it.

```javascript
async function createDraft(mailbox, to, subject, body) {
  const encodedMessage = generateEmailMessage(mailbox, to, subject, body);
  
  await fetch(
    `https://api.zoom.us/v2/emails/mailboxes/${mailbox}/drafts`,
    {
      method: 'POST',
      headers: {
        'Authorization': `Bearer ${accessToken}`,
        'Content-Type': 'application/json'
      },
      body: JSON.stringify({
        raw: encodedMessage
      })
    }
  );
}
```